A radio-station playlist annotator can't renew one station's Claude credentials, although renewals for all the other stations succeed. An engineer is weighing whether to wipe the record and start over.

With Linked billing (Claude Platform OAuth, beta), wiping may throw away a usable credential. An `invalid_grant` from `auth.claude.com` can mean that the customer's organization is suspended, and a refresh token blocked for that reason works again once the suspension ends. The engineer stops refreshing the station, keeps the token, leaves the station linked, and asks Anthropic support, or the Anthropic account team if the company has one, whether there is a suspension. If the cause is instead that the token expired or was already used, the connection ended, or its workspace was archived, the station has to be linked again.